**`--force-conflicts` in step 3**

`--force-conflicts` is the flag to add to `helm upgrade` when the sandbox chart's upgrade fails with only a conflict on `.spec.replicas`. It applies in step 3 of the self-hosted Claude Managed Agents move to Agent Sandbox `v1beta1` on GKE. Repeat the step with the flag, and continue only after the upgrade succeeds:

```bash
kubectl -n cma delete sandboxwarmpools --all
helm upgrade cma kubernetes/chart --namespace cma -f cma-values.yaml --wait --force-conflicts
kubectl -n cma rollout restart deployment
```